**Q: A teammate says Claude Code's `claude-api` skill treats refusals as free, both for billing and for rate limits. True?**

That is not what the skill says after its update in Claude Code 2.1.282. The guidance separates refusals by when they happen. Mid-stream refusals, which come after output has started, bill at normal rates. Pre-output refusals, which come before any output, count against rate limits. For how pre-output refusals are billed, the updated `claude-api` skill links to the "How refusals are billed" docs. According to the skill, then, a mid-stream refusal is billed normally, and a pre-output refusal still counts against your rate limits.